Logging a trace link right after starting a Claude Managed Agents (beta) session takes two values: the session's ID and the workspace of the API key. Use `default` for a key in the Default workspace and the workspace ID for a key in any other. Holding that value in a C# variable lets one line serve both cases. The pattern for the Default workspace is `https://platform.claude.com/workspaces/default/agents/sessions/{session.ID}`.

```csharp
string workspace = "default"; // or your workspace ID
Console.WriteLine($"https://platform.claude.com/workspaces/{workspace}/agents/sessions/{session.ID}");
```